"Why did my command run outside the sandbox?" a platform engineer asks. Daniel had set `sandbox.allowUnsandboxedCommands: false` in Claude Code, which turns on strict sandbox mode. Then he typed a shell command himself after `!` and saw that it was not confined.

This is intended. The `!` prompt is bash mode, where the person types a shell command directly. Claude Code 2.1.260, released September 3, 2026, changed commands typed at that prompt to run outside the sandbox even when strict sandbox mode is on. They behave like commands typed into one's own terminal.

For Daniel this has two consequences. A command that he needs to run unconfined can go through the `!` prompt without his turning strict mode off. He also shouldn't count on strict sandbox mode to contain what he types there himself on 2.1.260.